**Values a spend cap refuses**

Zero, negative numbers, decimals and non-US currencies all cause a budget request to fail in Claude Managed Agents (beta), each with status 400. So `"0"`, `"-100"` and `"25.00"` are invalid amounts, while `"125"` is valid and means $1.25. The cap must be a positive whole count of cents, and `USD` is the only currency accepted. These checks apply to `max_list_cost.amount` and `max_list_cost.currency`.